**The 200-subagent spawn cap, removed in Claude Code 2.1.224**

The 200-subagent-per-session spawn cap was a limit on how many subagents a single Claude Code session could start. Claude Code 2.1.224 removed it on August 7, 2026. After the change, long-running sessions stopped refusing new agents on account of that count. The removal didn't lift every restriction: concurrency limits and depth limits on subagents still apply.